**Q: My understanding is that a timer in an always-on agent never launches a run by itself and something else has to fire it. Have I got that right?**

You have. In Anthropic's guide "Building always-on agents," a scheduler, usually a background service, polls the timer store at a fixed interval. On each pass it does three things:

1. It scans the store and finds timers that are due.
2. It updates each timer by category: a follow-up (a deadline the agent set for itself) is marked done, and a schedule (a recurring task) gets its due time moved to the next occurrence.
3. It adds an event to the event inbox and wakes the worker.

You can build the scheduler as your own service or use a durable execution engine.